A data engineer named Tomás already gets short explanatory notes from Claude while it writes his pipeline code. He is tempted by a more hands-on setup in which he writes some of the code himself, but he worries that switching will cost him the notes.

It will not. His notes come from the explanatory-output-style plugin, and Anthropic's learning-output-style plugin (the Learning Style Plugin in `claude-plugins-official`) incorporates all of that plugin's functionality. This is how it differs from the original, unshipped Learning output style: it provides interactive learning and educational insights together. According to its README, anyone who previously used the explanatory-output-style plugin gets all of that functionality plus interactive learning features, meaning that Claude asks the user to contribute code at meaningful decision points.